A paused state in Zoom RTMS is 3 for a session but 5 for a stream, and resumed is 4 for a session but 6 for a stream. The remaining session values are 0 `INACTIVE` (default), 1 `INITIALIZE`, 2 `STARTED` and 5 `STOPPED`. The remaining stream values are 0 `INACTIVE` (default), 1 `ACTIVE` (streaming), 2 `INTERRUPTED` (connection problem), 3 `TERMINATING` and 4 `TERMINATED`. The Zoom plugin's `rtms` skill in anthropics/knowledge-work-plugins names the first list `RTMS_SESSION_STATE` and the second `RTMS_STREAM_STATE`.